`slab/` (or `safeguards-data/slab/`) is the prefix under which objects begin to appear in the bucket selected for **Sealed Safety Data storage**, the setting that decides where Anthropic sends a workspace's encrypted prompts, responses and model reasoning. In Enterprise Frontier Safeguards (beta, Claude Platform), they appear once the bucket selection takes effect. Their arrival signals that the change took effect only if no other workspace is already sending data to the same bucket.